A fallback model in server-side fallback, the Claude API beta behind `fallbacks`, doesn't see everything the first model had. Prompt caches belong to a single model, so the first model's cache isn't read. Preserved thinking blocks that the fallback model can't read are not used, and it answers without them. Images from MCP tools are left out once it takes over, with no error to signal the omission.